**Where to edit an organization environment on the web**

From September 18, 2026, Team and Enterprise users of Claude Code on the web who opened an organization environment through the Code tab saw a summary they could not edit. Under Claude Code 2.1.277, changes were made at Admin settings → Cloud environments. Admins searching for the Claude Code setting once called "Web" found it under a new label, "Cloud sessions".